An entire page of Claude Enterprise chat metadata can fail to load because of one chat whose tags cannot be read; List chats in the Compliance API does not return the remaining chats on that page. Get chat messages fails as well when the tags of the requested chat are unreadable. The client should wait and retry with backoff. The status code for this condition is 503.